**How many agents a coordinator may spawn from, and in what forms**

Between 1 and 20 distinct agents can be offered to a Managed Agents coordinator for spawning as session threads. Distinctness is judged once string forms and `self` have been resolved, and `self` is limited to a single entry. Three entry forms are described: a plain agent ID string, a reference with a version (`{"type":"agent","id","version"}`), and `{"type":"self"}` for recursive self-invocation. In the Anthropic Terraform provider, these rules apply to the `multiagent.coordinator.agents` list of `anthropic_beta_agent`.

```terraform
multiagent = {
  coordinator = {
    agents = [{ agent = { id = anthropic_beta_agent.reviewer.id, version = 1 } }]
  }
}
```